**Q: I'm building a retry loop for Claude Opus 5.5 that sends failed coding tasks back at `high` effort. Should the first pass be `medium`, since that's the default?**

Starting at `medium` wasn't the cheapest option in Anthropic's measurements. On its subset of the SWE-bench Pro software engineering benchmark, each policy re-ran only the first pass's failures at `high`:

- A `medium` first pass solved 96.0% to 97.1% for about $0.24 USD.
- A `high` first pass, re-run on its own failures, solved 96.9% for $0.31 USD.
- A `low` first pass solved 96.4% to 97.5% for about $0.17 USD.

Solve rates for Claude Opus 5.5 were close across all three, while both higher starting points cost more than `low`. Try `low` as the first pass and confirm the result on your own tasks.